Before launching a "connect your Anthropic organization" button, the product manager of a security training lab wants to describe what customers will see after they leave the app.

The button hands over a Claude API enrollment link for the customer's user profile, the record that identifies its traffic. After login, Anthropic's Verification Portal displays a card headed **Link your partner profile**. Four details appear on it: the training lab's platform name, the user profile's ID, the customer's organization, and the time the invitation expires.

The customer has two choices. **Link profile** accepts, while **Skip for now** proceeds into the portal with nothing linked. After accepting, the customer sees **Profile linked** and remains in the portal, where the programs available to their organization can be viewed and applied for. The portal doesn't redirect back, so the app should tell customers to return when finished.